The Mercado Pago plugin for Claude Code is described in its Claude marketplace listing as a "full-product integration toolkit". By that description it covers online checkout through Pro, Bricks and API, and in-store payments through QR and Point. The stated scope continues with subscriptions, marketplace, wallet and money-out. Security is included too, with 3DS and PCI named, and the list ends with reporting, SDKs (software development kits) and specialized integrations.